A CNC programmer is asked during setup how fast the shop cuts each material. Nothing is written down in a table; some values are in his CAD software and the rest are in the estimator's head.

The onboarding interview in Anthropic's Claude for Manufacturing plugin accepts cutting data in two forms. One is surface speed (SFM) and chip load (inch per tooth), given per material and tool class. The other is the name of the plant's Fusion tool library, if that is where the plant keeps it.

Having none doesn't stop setup. The interview's wording is: "If you don't keep cutting data, that's fine — hours from a drawing will be labelled as library defaults until you do." The numbers in the estimator's head can be given too, but a ballpark is recorded as `assumed`, never as plant data.